In daily mode, the `/brief` skill of Anthropic's legal plugin (repository anthropics/knowledge-work-plugins) has Claude check the calendar, if one is connected, for three things. It looks for today's meetings that need legal prep, such as board meetings, deal reviews and vendor calls. It looks for deadlines coming up this week, covering contract expirations, filing deadlines and response deadlines. It also picks up recurring legal team syncs.